A florist-ordering assistant registers each flower shop it serves so that Claude usage can be traced back to the shop. The backend calls Amazon Bedrock, and a second deployment on Claude Models on Google Cloud (Google managed) is planned. Yusuf worries that the category picked when registering a shop might be rejected by one of the two clouds, forcing a branch in his onboarding code.

The records are user profiles, and the category is the access type, which is either `application` or `passthrough`. Both values work on Amazon Bedrock, and both work on Claude Models on Google Cloud (Google managed). Neither platform rules out one of the types, so no branch is needed for these two clouds.

Yusuf creates the profiles in an Anthropic organization on another platform, usually the Claude API, and links each AWS account and Google Cloud project that will send the IDs.